Client retries in the Anthropic SDK default to 2, which is too few for a loop that handles async tools on the Claude Messages API (slow tool calls answered with `status: "running"` and finished later). With so few attempts, a short API overload can end the loop within seconds. The loop's `finally` block then stops whatever work is still running. Raise the number on the client, for example in Python:

```python
max_retries=10
```